Insight Timer's entry in the Claude marketplace has a "Tools" heading with exactly two names under it: `search_content` and `send_event`. These are the tools the listing names for the integration, which lets people ask Claude for meditations, breathwork, soundscapes, and talks and play them in Insight Timer.